**Q: What does Duvo mean by "abandoned work"?**

A: "Abandoned work" is Duvo's name for processes worth millions that nobody runs because there aren't enough hours in the day. Duvo, which builds Claude-based agents for retail and CPG operations, serves customers whose teams know exactly what needs to happen but can't get to all of it. As Anthropic's case study describes it, those operations teams cover the top 20 suppliers and the most urgent issues. What remains is the long tail: hundreds of smaller actions, worth millions in aggregate, that never get touched.